Three different Claude models run behind a wine retailer's catalog: `claude-haiku-4-5-20251001` tags grape varieties, `claude-sonnet-5-5` drafts tasting notes, and `claude-opus-5-5` writes long regional guides. Each job loops over thousands of bottles one call at a time, and nobody reads the output before morning. The developer wants a cheaper route but fears having to switch models to get it.

The Message Batches API fits, and no model has to change, because batch processing is available on every Claude model. It accepts many Messages requests together at `/v1/messages/batches`, processes them asynchronously, and charges 50 percent of standard API prices. Each request carries a unique `custom_id` and its own `params`, where `model` is set. A batch holds at most 100,000 requests or 256 MB, whichever is reached first, and processing can take up to 24 hours.